A nonprofit's program director wants a tidy, predictable web address for her grant project's status page so staff can type it from memory. She also worries that each update might land somewhere new and strand old links.

With the project-artifact plugin for Claude Code, she cannot pick the address, because artifact URLs are minted by the server. The plugin deals with the second worry by recording the URL after the first publish, so every later refresh lands on that same address. Since the link is assigned rather than chosen, the plugin's README suggests bookmarking it or adding it to the team's hub so others can find it. She can post it once on the staff hub and leave it there.